# Deciding where a Claude Desktop Code session runs

A session is one conversation in the Code tab of Claude Desktop, and it keeps a chat history of its own. Each session can run on your machine, in the cloud, or over SSH. Because the sidebar lists your sessions and lets several run in parallel, you make this choice per session. The choice also determines how you point Claude at your code.

**If Claude should work in a folder you pick,** click the project folder control, which sits next to the environment selector under the prompt box.

**If you want a cloud session,** you select repositories, not a folder.

**If you use a saved local or SSH environment,** its folders are already set. Changing them means editing the environment.

Some new sessions show the prompt box in the middle of the window. In that layout, two menus under the prompt box handle the same decisions:

| You want | Menu | Choose |
|---|---|---|
| A folder | Folder menu (first control) | A recent folder or **Open a folder** |
| Repositories for a cloud session | Folder menu | **Repositories** submenu |
| A saved environment | Folder menu | **Environments** submenu |
| Your computer or the cloud | **Runs on** (second control) | **Local** or **Cloud** |
| An SSH connection or WSL distribution | **Runs on** | **Other machines** submenu |

**If you need the Branch option or the Worktree switch** in the centered layout, select exactly one folder and make sure it is a local Git repository. Under those conditions, both controls are at the bottom of the **Runs on** menu.